The developer advocate at an observability vendor maintains a spreadsheet of writers worth following, and it has gone stale. She wants to learn whose posts people argued about this week, and she wants the result filed where her team already reads.

Two steps in the Field monitor quickstart, a Claude Managed Agents template, address this. Apart from its themed clusters of posts, the agent is instructed to list the people whose posts drove the most discussion during the lookback window. The measures it names are HN points (Hacker News), citations and RT velocity, and the prompt calls this list the "who to follow" delta. The final step handles delivery:

```markdown
5. Write a dated digest page to Notion under the team's field-watch database.
```

Notion is reached through the `notion` MCP server declared in the template's `agent.md`.